**Typed `/fast` in Claude Code, got "is not in your organization's allowed models". Why?**

Your administrators have set `availableModels`, an allowlist of the models people in your organization may select. Turning on fast mode can change which model your session runs on, so Claude Code checks the model the session would be using afterward. When that model is outside the allowlist, `/fast` declines to enable fast mode and prints the message you saw.

To use fast mode, the model it would switch you to has to be permitted by the list. The list lives in managed or policy settings, so an administrator is the one who can change it.